**Q: Which events should wake my code up after Claude calls `wait`, and is there a socket to keep alive in the meantime?**

There's no socket to keep alive. In async tools on the Claude Messages API, holding a `wait` call just means not answering it yet. The response containing the call has already returned, so no connection stays open.

Stop holding at whichever of these happens first:

1. A running tool call has a result to send.
2. The user sends a message.
3. The time limit passes, which is the smaller of Claude's `timeout_seconds` input and your `max_wait_seconds` setting.

Hold only when a call is running and the response calls no other tool. In the remaining cases, answer `wait` immediately.